**Code intelligence plugins for Claude Code**

A code intelligence plugin gives Claude in Claude Code precise "go to definition" and "find references" navigation. You install the one that matches your programming language. It is a recommended addition when the task is finding relevant code, such as locating the files that handle user authentication or tracing how a feature's components connect to one another.